A POST to `https://api.zoom.us/v2/users/me/meetings` needs `meeting:write`, so a token holding only `meeting:read` is refused for insufficient scope. Zoom reports this mismatch as error 4711. According to the Zoom plugin in Anthropic's knowledge-work-plugins repository, the remedy depends on the app type: S2S and Chatbot apps add the missing scope in Zoom Marketplace, while User and Device flows put it in the authorization URL. The user must also be re-authorized to grant the added scopes.